Halfway through wiring up registration from Claude, the developer of a beekeeping log gets confused: sometimes her server answers an authorization request, and sometimes it sends one. Both are expected, because signing in with Claude from a connector (a beta feature) uses two separate requests, the second nested inside the first.

The outer one is Claude's request. It arrives at her authorization server and asks for access to the beekeeper's account with her product. The inner one is her own sign-in request. It goes to `auth.claude.com` and asks who the person is, and the person approves it on Claude's approval page.

She labels the two in her code by their questions: "may Claude use this account?" for the incoming request, and "who is this?" for the outgoing one. Endpoints and behavior can change during the beta.